Rafael's client funded a private fund a few months ago, and it now shows a value several times the amount invested. The household return looks strong although every other holding is flat. He doubts the number.

Three checks in the data-sanity gate of the portfolio-rebalance-review skill, part of Anthropic's Claude for Financial Advisors plugin, apply to cases like this. Magnitude flags a gain that looks implausible for the asset type and time held, and Claude confirms the mark, or valuation, with the advisor before using it. Aggregation flags a sleeve or household return materially inconsistent with the sum of its parts; one position driving the whole household return while everything else is flat or negative is "a signal, not a fact." Temporal flags any position whose valuation date precedes its first funding or contribution transaction.

Rafael's fund matches the skill's own example for Magnitude.